Sessions in Claude Managed Agents keep history and files for the developer, which differs from the Messages API, where the developer manages the conversation history. Claude Managed Agents is Claude Platform's prebuilt agent harness on managed infrastructure. Anthropic runs its tool loop and its multiagent orchestration, and it is best suited to agents that are complex and long-running.